**The Claude Console wizard filled in both `claims.oid` and `subject_prefix` with the same GUID. Is that a mistake, and which one restricts the rule to my workload?**

It's intentional: the wizard sets both, and for Microsoft Entra ID they are equivalent as long as each holds the managed identity's full object ID. An exact `claims.oid` value is how you limit a Workload Identity Federation rule to a single Azure workload. A hand-written `match` block for v2.0 tokens looks like this, with the complete object ID replacing the shortened sample:

```json
"match": {
  "audience": "<APP_ID>",
  "claims": {
    "oid": "9f8e7d6c-1a2b-3c4d-5e6f-...",
    "tid": "<TENANT_ID>"
  }
}
```

If you edit `subject_prefix`, never shorten it to a partial GUID or use a wildcard, because it then matches more identities than intended.